**`com.anthropic.claudecode` and `HKLM\SOFTWARE\Policies\ClaudeCode`**

The `com.anthropic.claudecode` plist on macOS and the `HKLM\SOFTWARE\Policies\ClaudeCode` registry key on Windows hold Claude Code's OS-level managed policy, the organization settings delivered through the operating system. Both locations work no matter which API provider Claude Code uses to connect to Claude. Writing to either one requires admin privileges, which makes them resistant to tampering.